**The upload target's response in Claude file transfers**

The response from an upload target tells Anthropic's servers whether a file for an MCP connector was stored. Under the experimental File Uploads and Downloads extension (`io.modelcontextprotocol/files`), the target should return a `2xx` status only after the whole file is stored, and send the response uncompressed. Claude ignores the response body. Any other status fails the upload. After a failure the MCP server gets no second tool call, so it should delete staged bytes once `requestState` expires.